A mobile app studio's lead agent usually edits a screen or two, but sometimes a rebrand touches every screen file. The developer is about to write a fan-out script for those large jobs.

Claude Managed Agents (beta) offers dynamic workflows, runs that handle work with many pieces better than a roster of subagents. They are on by default with the `multiagent_20261001` type. Recommended practice is to keep them on and state in the coordinator's `system` prompt which tasks start a run. In Python:

```python
lead = client.beta.agents.create(
    name="App lead",
    model="claude-opus-5-6",
    system="Edit a few screens yourself. For a change across many screen files, start a workflow run.",
    tools=[{"type": "agent_toolset_20260401",
            "default_config": {"permission_policy": {"type": "auto"}}}],
    multiagent={"type": "multiagent_20261001",
                "subagents": {"type": "enabled", "predefined_agents": [{"type": "self"}]},
                "workflows": {"type": "enabled"}},
)
```

With workflows on, the session should have a budget. The exception is a user who declines workflows or asks to keep the agent's cost down; `{"type": "disabled"}` turns them off.